**Q: After we publish a fix to our internal plugin marketplace, will Claude Code pick it up on people's machines, or can we stop that happening?**

The `autoUpdate` field in the marketplace's `extraKnownMarketplaces` entry controls this. With `"autoUpdate": true`, Claude Code keeps the marketplace and its plugins refreshing in the background. With `"autoUpdate": false`, that background refresh is turned off.

The field sits beside `source` inside the entry, as in this managed settings example:

```json
{
  "extraKnownMarketplaces": {
    "your-marketplace": {
      "source": { "source": "github", "repo": "your-org/your-marketplace" },
      "autoUpdate": true
    }
  }
}
```

Pick `true` if you want published changes to flow to users automatically, and `false` if you don't.